# Troubleshooting SSH sessions in Claude Desktop after the October 2026 updates

**A host that worked before is refused.** Claude Desktop v3.1623.0 (2026-10-20) extended `sshHostAllowlist`, the list of permitted SSH hosts, to jump hosts as a breaking change. Every `ProxyJump` host, and the host in a `ProxyCommand` written `ssh -W %h:%p host`, had to appear by its `HostName` on each list that was set, in claude.ai admin settings and in Claude Code's managed settings. Where claude.ai admin settings apply, also check the computer's own list: a host missing there is refused whatever the admin settings allow, and an empty or malformed list turns SSH off. With no list on the computer, only the admin list counts.

**The session won't start on a macOS or Linux host.** Since v3.1623.0, this happens when the host can't report the real location of a session folder. Start a new session from paths with no symbolic links.

**An added folder is listed but unused.** The same release made WSL sessions, and SSH sessions on macOS and Linux hosts, drop a folder whose saved path is relative, begins with `//`, or has a leading or trailing space.

**Desktop MCP servers are missing remotely.** They stopped starting on hosts whose administrator allows only their own servers through Claude Code's `managed-mcp.json`.

**The Browser pane forgot a sign-in.** From v3.1623.0, sign-ins in SSH sessions stayed separate per session and lasted only until the app quit. Localhost (your computer) and private-network addresses opened only when typed, and intranet sites at public-looking names stopped opening even then.

**Choosing an SSH client on Windows.** For third-party deployments, v3.6556.1 (2026-10-22) let `sshClientPath` (beta) accept Git for Windows' `ssh.exe` or another OpenSSH 8.5 or newer under Program Files. Device management, or the bootstrap server it names, must set it together with `sshTransport` set to `system-openssh`.